**`--aws-sigv4` in the Amazon Bedrock memory store request**

`--aws-sigv4 "aws:amz:$AWS_REGION:bedrock"` is the curl option that applies AWS SigV4 signing in Anthropic's example for the beta Retrieve a Memory Store endpoint on Amazon Bedrock, which fetches a Managed Agents memory store, a named container for agent memories. It appears alongside `--user`, which passes the access key ID and secret access key joined by a colon, and the `x-amz-security-token` header, which carries the session token.

```bash
--aws-sigv4 "aws:amz:$AWS_REGION:bedrock" \
--user "$AWS_ACCESS_KEY_ID:$AWS_SECRET_ACCESS_KEY" \
-H "x-amz-security-token: $AWS_SESSION_TOKEN"
```